**Should I schedule a recurring job to keep Anthropic's copy of GitHub's public keys fresh for federation?**

No such job is needed. When you register GitHub Actions as a federation issuer for Claude API Workload Identity Federation, choose discovery mode for the JWKS (the JSON Web Key Set, meaning GitHub's public signing keys):

```json
{
  "name": "github-actions",
  "issuer_url": "https://token.actions.githubusercontent.com",
  "jwks": { "type": "discovery" }
}
```

Discovery is the right mode here because GitHub publishes both its OIDC discovery document and its JWKS publicly. With `"type": "discovery"` set, Anthropic refreshes the keys automatically whenever GitHub rotates them. Enter these values in the Claude Console wizard or send them to the Admin API.